**Q: A teammate rejected my pull request because it detects Claude API rate limits with a regex on the error text. It works in testing. Is this just a style preference?**

Your teammate has the recommended practice right. Claude API errors should always be handled through the typed exception classes of the Anthropic SDK, not by matching strings in error messages. Each HTTP status code maps to a specific exception class in each SDK, so a class already identifies what your regex is trying to detect. A 429 response, for example, arrives as `anthropic.RateLimitError` in Python, `Anthropic.RateLimitError` in TypeScript, `RateLimitException` in Java and PHP, and `AnthropicRateLimitException` in C#. In Python the regex becomes:

```python
try:
    msg = client.messages.create(...)
except anthropic.RateLimitError as e:   # 429
    ...
```